**Valuation folder access and drag-in files for a reserve review**

The Claude desktop app lets a user give Claude access to a valuation folder, which is one of two ways to supply the files for Claude Academy's reserve review workflow. The other way is to drag in the reserve workbook and the prior-year filing memo. In the workflow's example, the valuation folder holds the Q1 reserve workbook for Personal Auto BI and the prior-year filing memo.